**Decision guide: `"first-wins"` or `"merge"` for Claude Code managed sources**

An organization can deliver Claude Code policy through several admin sources, such as server-managed settings, an MDM policy and a managed settings file. The managed setting `managedSourcesBehavior`, available in Claude Code v2.1.242 or later, decides whether one of them applies or all of them combine.

*Can developers create or edit an MDM policy or a managed settings file on their machines?* If they can, stay on `"first-wins"`, the default. Under `"merge"`, Claude Code adds entries from lower sources to the policy, including `permissions.allow` rules, so `"merge"` is appropriate only when developers can't write to those sources.

*Should one source define the policy?* Then `"first-wins"` fits. The source that Claude Code selects supplies the policy, and lower sources contribute only the keys that Claude Code reads from every admin source.

*Should every delivered source contribute its keys?* Then choose `"merge"` and set it in the highest-priority source you deploy:

```json
{
  "managedSourcesBehavior": "merge"
}
```

Add the same key to the MDM profile of any machine that doesn't receive server-managed settings. Placement matters because Claude Code reads the key from the source it would select under `"first-wins"`, or from a higher-ranked source that sets it.

*Is the only goal to block startup until server-managed settings are fetched?* Merging is unnecessary for that. Claude Code honors `forceRemoteSettingsRefresh: true` from any admin-controlled managed source, whatever its priority. Putting it in an MDM profile or the managed settings file makes the block apply on the very first launch, before server-managed settings arrive.